**I'm a product manager, and our designer and I keep hearing about Claude Code. Does Anthropic share how its own people use it, or is it all written for engineers?**

It goes well beyond engineers. "How Anthropic teams use Claude Code" is a post on the claude.com blog that describes real workflows from Anthropic's engineering, product, design, and data teams. You can read it at https://claude.com/blog/how-anthropic-teams-use-claude-code.

Three deep-dive posts cover other functions:

- Legal: https://claude.com/blog/how-anthropic-uses-claude-legal
- Marketing: https://claude.com/blog/how-anthropic-uses-claude-marketing
- Cybersecurity: https://claude.com/blog/how-anthropic-uses-claude-cybersecurity

The main post is also one of the resources that the Claude Code prompt library, a collection of copy-paste prompts tagged by task and role, draws its patterns from.